**Q: I'm reviewing a teammate's Claude Code plugin hooks. Is there a do-and-don't checklist I can hold them against?**

The hook-development skill in the plugin-dev plugin has one. Its recommended practices are to:

- Use prompt-based hooks for complex logic
- Use `${CLAUDE_PLUGIN_ROOT}`, the plugin directory variable, for portability
- Validate all inputs in command hooks
- Quote all bash variables
- Set appropriate timeouts
- Return structured JSON output
- Test hooks thoroughly

It warns against:

- Using hardcoded paths
- Trusting user input without validation
- Creating long-running hooks
- Relying on hook execution order
- Modifying global state unpredictably
- Logging sensitive information

On execution order, the skill notes that all matching hooks run in parallel with non-deterministic ordering.